**Claude Models on Google Cloud (Anthropic managed): first steps**

Claude Models on Google Cloud (Anthropic managed) is the Google Cloud offering in which Anthropic operates the Claude API. Getting started takes two steps in order: set up your account, then make your first request. In the Google Cloud console, the offering appears as the option labeled **Anthropic managed**, and it comes with a new Anthropic organization for your project. Once the account exists, requests go to `claude.googleapis.com` and use the same format as the Claude API, with `model` in the request body and an `anthropic-version` header.